One call can set up chat in a Zoom Video SDK for Web app: fetch the chat client, subscribe to four events (`chat-on-message`, `chat-privilege-change`, `chat-file-upload-progress`, `chat-file-download-progress`) and load the session's messages through `getHistory()`. The app supplies its own behavior in `onMessageReceived`, `onPrivilegeChange`, `onUploadProgress`, `onDownloadProgress` and `renderMessages`. This design is the `init()` method of `ChatManager`, the example class in the chat guide of the partner-built Zoom plugin for Claude.

```javascript
const chatManager = new ChatManager(client);
chatManager.init();
```